During a team training day, Yuki's practice agent describes a mock customer as an easy renewal, while the agent on her neighbor's laptop raises an alarm about the same account. They are both running the Account Intelligence breakout from Anthropic's `anthropics/agent-sdk-workshop` repository, which builds a pre-renewal briefing agent, and Yuki wants to know what to change.

In this exercise the prompt determines how deeply the agent digs into A-2201 (Pelledryn Data Sciences), an account with strong usage whose executive sponsor is leaving. "Summarize the account" leads the agent to read the happy numbers and call the renewal easy. "Check every interaction against the risk playbook before assessing health" leads it to find the sponsor-departure note in the interaction history, cross-reference the playbook, and flag the risk. Yuki should replace her request for a summary with the second instruction and ask for the briefing again.